**v2.0 (login.microsoftonline.com)** is the **Token issuer** option to choose in the Claude Console's **Connect workload** wizard when your Microsoft Entra audience registration emits v2.0 tokens. It corresponds to this value on the Anthropic federation issuer, with your tenant ID in place of `<TENANT_ID>`:

```json
{ "issuer_url": "https://login.microsoftonline.com/<TENANT_ID>/v2.0" }
```

The option is not preselected. The selector opens on v1, and that default exists for tenants whose existing app registrations emit v1.0 tokens.